# Decision guide: memory tool, tool use clearing or thinking management?

Agents built on Claude that run for a long time or across sessions tend to hit two problems: they lose learned patterns between conversations, and their context windows fill up during extended interactions. The Claude Cookbook notebook "Memory & context management with Claude Sonnet 4.6" (May 22, 2025) uses the memory tool for the first and context editing for the second. Match your symptom to a feature.

**You explain the same background in every new conversation.** Use the memory tool (`memory_20250818`). In a first session, Claude Sonnet 4.6 solves a problem and records the pattern. In a later session it applies that pattern immediately and works faster, so the agent improves at your specific tasks over time.

**Old tool results crowd a long session.** Use tool use clearing, the context editing strategy `clear_tool_uses_20250919`. When the context grows large, it clears old tool results.

**Extended thinking blocks need managing.** Use thinking management, the context editing strategy `clear_thinking_20251015`. It requires thinking to be enabled, so it is an option only for agents that run with thinking on.

**Both problems appear.** Combine memory with context editing. A customer support bot is one such case. With memory and context management it can learn a user's preferences and communication style, remember common issues with their solutions, and build a product knowledge base from its interactions.

| Need | Feature | Identifier |
|---|---|---|
| Learning across conversations | Memory tool | `memory_20250818` |
| Clearing old tool results | Tool use clearing | `clear_tool_uses_20250919` |
| Managing thinking blocks (thinking enabled) | Thinking management | `clear_thinking_20251015` |